Searching Slack by keyword from inside Claude is something Zapier team members do through the Zapier MCP. Behind it is Claude's integration with the Model Context Protocol, or MCP, which links Claude to Zapier's internal tools and data sources. Anthropic's Claude Enterprise case study ranks this integration as equal in importance to artifacts and reasoning in Zapier's choice of Claude, and Lead Product Manager of AI Reid Robinson called working with MCP servers "incredibly powerful."